"My access in this workspace changed overnight," a backend developer tells the support desk. The technician on duty needs to see what the developer's role used to be and what it is now.

In the Claude Compliance API, changes to a workspace member appear as `platform_workspace_member_updated` in `GET /v1/compliance/activities`. The activity names the person with `user_id` and the workspace with `workspace_id`. An optional `updates` array describes the change itself. Every item in it has three fields:

- `type`: the member field that changed, either `workspace_role` or `unspecified`
- `previous_value`: a string
- `current_value`: a string

The technician filters with `activity_types[]=platform_workspace_member_updated`, finds the developer's `user_id`, and looks for an item whose `type` is `workspace_role`. Its two values show the old and new role. Because `updates` is optional, some records may not include it.